**First the run, then the agent's turn, then evaluation**

To predict when an agent's work may be evaluated in Claude Managed Agents (beta), follow the order of events around a dynamic workflow run. While the run is running, nothing is evaluated. The run then ends and the agent responds to its ending notice, the server's off-stream message about the run's end. That response can set an evaluation going. This ordering concerns sessions that have an outcome defined.